# Onboarding memo: before your first Claude tool

Welcome to the team. Your first task is to let Claude call one of our functions, so here is what to settle beforehand.

**Setup.** You need a Claude API key and either an SDK or cURL working on your machine.

**Platforms.** Defining tools is stable on each of these: the Claude API, Amazon Bedrock, Amazon Bedrock (bedrock-runtime), Claude Platform on AWS, Microsoft Foundry, and Claude Models on Google Cloud in both its Anthropic managed and Google managed forms.

**Models.** Pick any ID from this table.

| Family | Supported IDs |
| --- | --- |
| Haiku | `claude-haiku-5-5`, `claude-haiku-4-5-20251001` |
| Sonnet | `claude-sonnet-5-6`, `claude-sonnet-5-5`, `claude-sonnet-5`, `claude-sonnet-4-6` |
| Opus | `claude-opus-5-6`, `claude-opus-5-5`, `claude-opus-5`, `claude-opus-4-8`, `claude-opus-4-7`, `claude-opus-4-6`, `claude-opus-4-5-20251101` |
| Fable | `claude-fable-5-2`, `claude-fable-5-1`, `claude-fable-5` |
| Mythos | `claude-mythos-5-2`, `claude-mythos-5-1`, `claude-mythos-5`, `claude-mythos-preview` |

**Product.** The wiring depends on which product you build on. With the Messages API, the definition goes in the request's `tools` parameter, and you return results as `tool_result` blocks. With Managed Agents, you declare the tool on the agent itself using `type` `"custom"`, then receive calls as `agent.custom_tool_use` events.

**Name.** A user-defined tool's `name` has to satisfy `^[a-zA-Z0-9_-]{1,128}$`. That allows letters, digits, underscores and hyphens, from 1 up to 128 characters, so `send message` and `slack.send` are both out. Because our tools reach several services, start each name with its service, as in `slack_send_message` or `github_list_prs`. The prefix keeps selection unambiguous while the library grows, and it is especially important if we use tool search.